Yesterday a product manager at a meal-kit company clicked through the Claude Console and created the connection Claude will use to reach an orders MCP server. Today the developer running the Kubernetes install wants to use that one and avoid getting a new one.

A single value controls this in the Anthropic Helm chart for MCP tunnels on Claude Platform (research preview). With programmatic access, `tunnel.id` in `values.yaml` decides between creating and attaching.

An empty string tells the setup hook to create a tunnel during install:

```yaml
tunnel:
  id: ""
```

A tunnel ID attaches the deployment to an existing tunnel made in the Console:

```yaml
tunnel:
  id: "tnl_..."
```

The developer records the `tnl_...` ID of the product manager's tunnel and uses the second form. Creation by the setup hook applies to programmatic access only, since manual provisioning always starts from a Console-created tunnel.